A translation agency's glossary assistant calls a hosted terminology tool server through Claude. A sister office wants to reuse the code but reaches Claude through Microsoft Foundry, so the developer is writing a short fact sheet on where the feature runs and on what terms.

The feature is the MCP connector, which connects to remote Model Context Protocol (MCP) servers straight from the Messages API. It is offered on four platforms, in beta on each:

- Claude API
- Claude Platform on AWS
- Claude Models on Google Cloud (Anthropic managed)
- Microsoft Foundry

The sister office's platform is on the list, so the connector is available there too. The fact sheet has a line for data handling as well: the MCP connector is not eligible for zero data retention (ZDR), and its data is retained according to standard policy.